**Q: Most assistant messages in my TypeScript Agent SDK logs have no `user_message_uuid`, and once I saw a `resume_reason` next to it. When do these appear?**

Both are optional fields on `SDKAssistantMessage`, so gaps are expected. Claude Code sets `user_message_uuid` (a string) and `user_message_uuids` (an array of strings) on a turn's first assistant message, and only under certain conditions, so don't count on every turn having them.

`resume_reason`, also a string, relates to restarts. When the turn continues one that a restart interrupted, the assistant messages that carry the two user-message fields also carry `resume_reason`.

```typescript
function inspect(msg: SDKAssistantMessage) {
  if (msg.resume_reason) {
    console.log(msg.user_message_uuid, msg.resume_reason);
  }
}
```